# Briefing for a new organization owner: project tags requests you'll receive

Welcome to the owner role. Developers here manage project tags, a beta feature, through the Claude Admin API with the beta header `ce-project-tags-2026-10-09`. A tag key names a tag, and it either accepts only values on its list or takes any value. Expect messages like these.

**"The list is full."** Each list has a limit on active values. At that limit the API returns a `400` error with the code `too_many_listed_tag_values`. You can archive values in claude.ai.

**"Something is archived."** Ask for the exact code, because three `400` codes involve archiving:

| Code | What is archived | Next step |
| --- | --- | --- |
| `tag_value_not_on_list` | Possibly the value, on a list-only key | You restore it if it's archived; otherwise it gets added |
| `tag_value_archived` | The value, on the list kept by an any-value key | The developer uses another value |
| `tag_key_archived` | The tag key | The key is the problem, not the value |

Before you archive a value on a list-only key, check whether developers still send it, since their requests would then get `tag_value_not_on_list`.

**"The report shows the old value"** or **"the report shows nothing."** Ask when the tag was last changed. A report can display the previous value or no value for a while afterward, so a recent change means checking again later. When the change isn't recent, ask three questions: Did the usage happen before the tag? Does the usage lack a project? Was the project upgraded? Any one of these can account for what the report shows.